A rival just launched a new product, and Kwame, a product marketer at a logistics startup, has been asked two things: where can we still win, and where could we get hurt? The competitive-brief skill in the marketing plugin of Anthropic's knowledge-work-plugins repository gives each question its own part of the brief.

Opportunities lists four kinds of opening: positioning gaps Kwame's company can exploit, messaging angles competitors have not claimed, audience segments they are underserving, and content or channel opportunities.

Threats lists three kinds of risk: areas where competitors are strong and his company is vulnerable, trends that favor the competitors' positioning, and recent moves that could shift the market. The new launch is a candidate for that last category.

The skill's description names this situation as a use case: a competitor makes a move and the impact needs assessing. Kwame triggers it with `/competitive-brief`.